**The five tradeoff levers**

Fast mode, effort, model choice, turning thinking off and limits on the longest task are the tradeoff levers for Claude API latency. The label reflects an exchange: each one gains seconds by giving up dollars, capability or answers. Where no other priority sets a sequence, tradeoffs are tested last, following request and display settings and then loop and output changes. Each tradeoff has to pass through the eval, the workload's test of results, like any other latency change.